**Can my analysts investigate flagged messages from the safety data bucket?**

*I assumed that's where the evidence lives. We attached it to our Claude Platform workspace yesterday.*

They can't. In the Enterprise Frontier Safeguards beta, the safety data bucket holds Sealed Safety Data, which your team can't read. You select it under **Sealed Safety Data storage**. Readable Safety Cases and Transcripts go to the Case bucket, chosen under a separate setting, **Safety Case and Transcript storage**. The safety data bucket still matters, since a workspace gets Safety Case files only if it has one. Timing counts too: on Claude Platform, Safety Case files cover only messages sent after the workspace starts using its safety data bucket, so your traffic from before yesterday's switch is excluded.